Tomasz, a hobbyist developer, wired an early add-on to the Model Context Protocol (MCP) into his weekend project. A month later the design had shifted with no announcement, and his integration stopped matching it.

The add-on was an MCP extension at the Experimental stage, the first of three lifecycle stages (Experimental, Beta, Stable). At this stage any protocol change is allowed, at any time, without notice. Implementers can expect nothing, because the design may change or disappear entirely. An extension enters the Experimental stage when an Extension Maintainer adds it, or when any Maintainer creates a repository with the `experimental-ext-` prefix. If Tomasz keeps building on an Experimental extension, he should plan for unannounced changes and for the chance that it goes away.